**Decision guide: MCP tool, resource, or prompt?**

Each thing you add to an MCP server can be a tool that Claude calls, a resource (data a person attaches to a message), or a prompt (a saved message a person sends). The questions below use a server for booking meeting rooms from Claude Code or the Claude app, which both support all three kinds.

**Does it change something?** Make it a tool. Resources are read-only and prompts are only messages, so neither one can book a room. That job belongs to `book_room`.

**Does Claude look it up in the middle of a task?** Make it a tool, even when it only reads. Claude can call a tool whenever it needs fresh data, while an attached resource shows the data as it stood when the message was sent. Rooms get booked all day, so `find_available_rooms` is a tool.

**Does the person already know which data Claude needs?** Make it a resource. Picking the spring workshop agenda from a menu is quicker than describing or pasting it, and Claude doesn't have to work out which agenda is meant, as it would with a search tool.

**Do people send the same message often?** Make it a prompt. A team picks "Book a room for our team meeting next Monday at 10 a.m." instead of retyping it, so nobody omits a detail. Claude then calls `find_available_rooms` and `book_room`.

**Is it still unclear whether it's a resource or a prompt?** Ask whether the text is the whole message. The weekly request is complete by itself, so it is a prompt. The agenda accompanies words the staff member writes, so it is a resource.